**Doesn't putting a frontier model in charge of a giant migration get expensive fast? How did the economics look for Block?**

Bradley Axen, Block's Head of AI Capabilities, said in an October 2026 interview with Anthropic that "the economics work out well." He was describing early results from migrations in which Claude Fable 5 acted as orchestrator, planning the work and directing smaller worker models. Those early results showed the orchestrator spending frontier tokens on complex, upfront planning, and then driving a higher percentage of tokens to the smaller workers, without a drop in quality. As for scale, Axen said Block might merge a thousand pull requests orchestrated by Fable in any given migration, which lets engineers focus on hard design decisions instead of mechanical work.